# Decision guide: model and cost settings added in Claude Code 2.1.243

Claude Code 2.1.243 introduced settings that control which models are offered, how long prompts stay cached and which prices appear in cost figures. Each one answers a different need.

**If you want to decide what `/model` shows,** use `modelPicker`. It curates the picker with an ordered, labeled list of models. Any id spelling is accepted, including Vertex and Bedrock ids. You also choose how the list relates to the built-in lineup: it can be appended to that lineup or replace it.

**If you want a longer cache for the main conversation only,** use `promptCacheTtl` and `subagentPromptCacheTtl`. TTL stands for time to live, the period a cached prompt lasts. The pair is for API-key and cloud-provider users, and it lets the main conversation keep a 1-hour prompt cache while subagents stay at 5 minutes.

**If your organization pays contracted rates,** the relevant setting is `modelPricing`, which is a managed setting. It makes `/cost`, the status line and telemetry cost figures use the organization's per-model rates and discount multiplier in place of list price.

**If you go by list price for Sonnet 5,** no setting is involved. The 2.1.243 release updated both the `/model` picker and the bundled `claude-api` skill to present Sonnet 5's $2/$10 per Mtok (million tokens) as its standard list price, where it had been shown as a limited-time promo.